The workflow improvement planner, a Claude Academy use case for Claude.ai, lists file uploads as required context. When a nonprofit asks Claude to build the planning template, it attaches documents about its real processes. The examples given are two PDFs, one describing a monthly donor report process and one containing a volunteer intake form. These files give Claude real context to work with, so the result is more than a generic template.